Running a meeting prep twice in one day for the same household raises a naming collision, since both runs would use this pattern with an identical date:

```
"{Household Name} — Pre-Meeting {YYYY-MM-DD}"
```

The later run gets a short distinguishing suffix and does not overwrite the earlier one. The reason given is that a name in the portfolio analytics platform, such as BlackRock Advisor Center, has to be unique across the advisor's saved portfolios and households, with comparison done on trimmed text and sensitive to case. The rule is stated in the `/pre-meeting` skill from Anthropic's Claude for Financial Advisors plugin.